**Server-managed settings plus a fallback in mixed-provider Claude Code deployments**

Server-managed settings, the remotely delivered form of Claude Code organization policy, should be paired with a fallback when an organization uses more than one API provider. Administrators configure server-managed settings for users who sign in with claude.ai, and add either a file-based `managed-settings.json` or a plist/registry policy. The fallback ensures that users on other providers still receive managed policy.